To reach teams that use Claude through the Claude Marketplace, a builder creates a connector or plugin. Anthropic's guidance from September 23, 2026 points such builders to two standards for that work, both of which the company describes as open and as ones it pioneered. They are the Model Context Protocol, abbreviated MCP, and Agent Skills.